Four tools handle aliases when Claude works with a particular macOS email client: one to list them, one to create, one to update and one to delete. In order, these are list_aliases, create_alias, update_alias and delete_alias. They are part of the MCP server for Airmail, which the Claude marketplace offers as a plugin named Airmail.